**When I start a Managed Agents session, is `agent` supposed to be a string or an object? I've seen both in people's curl scripts.**

Both are valid. On `POST /v1/sessions` in Claude Managed Agents (beta header `managed-agents-2026-04-01`), the `agent` field tells the session which existing agent to use, and it accepts two ways of naming it.

The short form is the plain ID string:

```json
"agent": "agent_abc123"
```

The longer form is an object with `type`, `id` and a `version`:

```json
"agent": { "type": "agent", "id": "agent_abc123", "version": 1 }
```

Choose the object when you want to state a version, since the bare string carries only the ID. In either case the ID comes from an earlier `POST /v1/agents` call, because the agent has to exist before the session is started.